To constrain how a Claude response begins, a developer can write its opening words and send them as the last item in the `messages` array of a beta Messages API request, using the `assistant` role. The generated content picks up directly after those words. This technique is called prefill, and it works only on models that support it. Other models answer such a request to `POST /v1/messages` with a 400 error. A final message used this way looks like this:

```json
{"role": "assistant", "content": "The best answer is ("}
```